**Outside counsel has our purchase agreement and I only have a deal summary right now. Am I stuck until I get the full PA before I can start the integration-management skill in claude-for-legal?**

You are not stuck. The integration-management skill, in the corporate-legal plugin of Anthropic's anthropics/claude-for-legal repository, initializes from whatever deal artifacts you have: a purchase agreement (PA), a deal summary, or a closing checklist. A full PA produces the most complete tracker, while partial inputs produce a starter tracker for the attorney to fill in. The skill also connects to two files from the M&A cold-start. It instructs Claude to read `deal-context.md` for the deal code, target, close date and deal lead, and to inherit any post-close items from `closing-checklist.yaml` when that file exists.